To begin using Anthropic's FedRAMP High authorized product, a government organization submits a request through the Contact Sales form. The form asks for an industry, and the option to choose is "Government & Public Sector". That request is the route into Claude for Government. An administrator guide written for the product is where Anthropic directs those who want to learn more.